Organization-owned plugins in a `manual` marketplace receive new versions by upload through the Claude Plugins API. One risk comes with that upload: if the plugin is not pinned (setting `served_version_id` pins it), members can lose it through content scanning. Member-owned plugins in a `manual` marketplace work differently. The Plugins API cannot upload to them, and their owner is the one who stores new versions, working in claude.ai.